**`$client->messages->raw->create()` for reading rate-limit headers**

`$client->messages->raw->create()` sends a Messages request through the Claude API PHP SDK and returns the HTTP response, headers included. It takes one array of camelCase keys. `getHeaderLine()` then reads rate-limit headers such as `anthropic-ratelimit-requests-remaining` and `anthropic-ratelimit-tokens-reset`, and `parse()` produces the normal message result from the same response.

```php
$response = $client->messages->raw->create([
    'model' => 'claude-opus-5-6',
    'maxTokens' => 1024,
    'messages' => [['role' => 'user', 'content' => 'Hello']],
]);

echo $response->getHeaderLine('anthropic-ratelimit-requests-remaining'), "\n";
echo $response->getHeaderLine('anthropic-ratelimit-tokens-reset'), "\n";
$message = $response->parse();
```